**Sending one tenant's Claude Code data to a fixed folder**

Suppose tenant A's session transcripts should always land in `/srv/tenant-a/projects/work/`, with auto memory in the `memory/` subfolder at `/srv/tenant-a/projects/work/memory/`, regardless of the directory Claude Code is launched in. On Claude Code v2.1.234 or newer, point `CLAUDE_CONFIG_DIR` at the tenant's directory and give `CLAUDE_CODE_PROJECT_DIR_NAME` the value `work` when starting the CLI:

```bash
CLAUDE_CONFIG_DIR=/srv/tenant-a CLAUDE_CODE_PROJECT_DIR_NAME=work claude
```